**If I want to take one agent off a Zoom Contact Center queue, I put their user ID in the URL and send DELETE. Do I have that right?**

Yes. DELETE `/contact_center/queues/{queueId}/agents/{userId}` unassigns a single queue agent, and its operation ID is `deleteQueueAgent`. That same per-agent path accepts PATCH to update a queue agent (`updateQueueAgent`).

The Contact Center reference in the partner-built Zoom plugin for Claude puts the other two agent operations one level up, at `/contact_center/queues/{queueId}/agents`. GET on that path lists the queue's agents (`getQueueAgents`), and POST assigns agents to the queue (`assignQueueAgents`).